**Q: If my Claude Managed Agents session kicks off a big workflow, is the main agent stuck relaying messages between workers? My users still want to chat with it.**

The main thread stays free. In a dynamic workflow, part of multiagent orchestration (beta), Claude writes a program that orchestrates many agents in the background. That program moves context and results from one agent to the next programmatically, with no direct involvement from Claude in the handoffs.

Since the relaying is done by code, the main session thread can keep communicating with your user. It can also check in on running workflows, whether there is one or several, and report on their progress while the agents keep working.